`HEADERS` is a bash array that holds the four `-H` options shared by cURL requests to Claude Managed Agents, including the beta header. Expanding it as `"${HEADERS[@]}"` passes them to `curl`, and `-d` carries the agent's JSON with its tool configuration. The request below creates an agent with both web tools off.

```bash
HEADERS=(
  -H "Content-Type: application/json"
  -H "x-api-key: $ANTHROPIC_API_KEY"
  -H "anthropic-version: 2026-10-21"
  -H "anthropic-beta: managed-agents-2026-04-01"
)

curl -X POST https://api.anthropic.com/v1/agents \
  "${HEADERS[@]}" \
  -d '{
    "name": "Coding Assistant",
    "model": "claude-opus-5-6",
    "tools": [
      {
        "type": "agent_toolset_20260401",
        "configs": [
          { "name": "web_fetch", "enabled": false },
          { "name": "web_search", "enabled": false }
        ]
      }
    ]
  }'
```